**I wrote a code-reviewer subagent that I really like. Is there any way to have my whole Claude Code session behave as that agent, and not only delegate to it?**

Yes, through the `agent` setting. It runs the main thread as the subagent you name, so Claude Code applies three things from that subagent to your session: its system prompt, its tool restrictions and its model.

```json
{
  "agent": "code-reviewer"
}
```

The key has a second effect worth knowing about: it also sets the default agent for sessions that you dispatch from `claude agents`. If you want a different agent for a single session, pass the `--agent` flag, which takes precedence over the setting.